**Delete, Archive or Remove: choosing the right call in the Anthropic Go SDK**

The beta organization services in anthropic-sdk-go, found under `client.Beta.Organization`, use a different method name depending on the resource you want to take out of use.

**For an organization invite, use `Delete`.** `client.Beta.Organization.Invites.Delete(ctx, inviteID)` sends DELETE /v1/organizations/invites/{invite_id}. It needs no params struct, just as `Invites.Get` needs none, and it returns `*anthropic.BetaOrganizationInviteDeleteResponse`.

**For a service account, use `Archive`.** The `ServiceAccounts` service has no `Delete` method. Call `client.Beta.Organization.ServiceAccounts.Archive` with the service account ID and an `anthropic.BetaOrganizationServiceAccountArchiveParams` body. The HTTP method is POST, the path is /v1/organizations/service_accounts/{service_account_id}/archive, and the result is the `*anthropic.BetaServiceAccount` itself.

**For one workspace membership of a service account, use `Remove`.** `client.Beta.Organization.ServiceAccounts.Workspaces.Remove` sends DELETE /v1/organizations/service_accounts/{service_account_id}/workspaces/{workspace_id} and returns `*anthropic.BetaOrganizationServiceAccountWorkspaceRemoveResponse`. Give it the workspace ID as the string argument, then `anthropic.BetaOrganizationServiceAccountWorkspaceRemoveParams`. The sibling methods `List` and `Add` put the service account ID in that position instead.

**For an external storage entry, use `Delete` with a params struct.** `client.Beta.Organization.ExternalStorage.Delete` takes the external storage ID and `anthropic.BetaOrganizationExternalStorageDeleteParams`, and sends DELETE /v1/organizations/external_storage/{external_storage_id}. It returns `*anthropic.BetaDeletedExternalStorage`, whereas `Get` and `Update` on that path return `*anthropic.BetaExternalStorage`.

```go
org := client.Beta.Organization
_, err = org.Invites.Delete(ctx, inviteID)
_, err = org.ServiceAccounts.Archive(ctx, serviceAccountID, archiveBody)
_, err = org.ServiceAccounts.Workspaces.Remove(ctx, workspaceID, removeParams)
_, err = org.ExternalStorage.Delete(ctx, externalStorageID, deleteBody)
```